**The tokenizer in Claude Haiku 5.5**

A tokenizer splits text into the tokens that a model counts. Claude Haiku 5.5 shares its tokenizer with Claude 4.7 and later models, which is the newer of Anthropic's tokenizers. Compared with Claude Haiku 4.5, identical text comes out to approximately 30 percent more tokens. Token estimates that were measured on Claude Haiku 4.5 will therefore run low when applied to Claude Haiku 5.5. The 30 percent figure is approximate.